**Code review: an agent loop on Claude Opus 5.6**

The submitted agent calls `claude-opus-5-6` on the Claude API and returns thinking blocks on every turn. This model has preserved thinking, so each such request faces a prefix check, which compares the `system`, `tools`, and earlier messages in front of each thinking block. Four findings follow.

**The system prompt is regenerated when the mode switches.** The loop also reloads instruction files into `system`. Please stop modifying `system` during a conversation. Append the agent's own instructions to `messages` as an entry with `role: "system"`, and put new values in the latest turn. If any of this text can be edited by other people, it needs separate handling and should not go through that route.

**The `tools` array is mutable.** The loop rewords a tool description in one branch and adds entries when an MCP server connects. Adding, removing, or rewording a tool changes the prefix. Hold `tools` constant, and add or remove tools in a system message.

**A filter drops thinking blocks with empty text.** This is a recognized way to fail the check, which rejects a history where a block between others was left out or moved. Send the assistant turn back as it arrived.

**Older turns are summarized while recent turns stay intact.** The recent turns still carry thinking whose prefix included the original history. Choose one of two remedies: have the Claude API write the summary, or strip the thinking blocks from the turns that are kept. Trimming and collapsing old turns call for the same choice.